**Explaining a small overrun to a finance reviewer**

A hard cap in Claude Managed Agents (beta) can finish slightly exceeded, and that is expected behavior. The request that carried spend over the limit was allowed to run to completion, and only then did the session pause with `budget_reached`. The two numbers to show the reviewer come from the session object: the cap, `max_list_cost`, inside `budget`, and the consumed list cost, `usage.list_cost`, inside `usage`. C# and Go name those objects `Budget` and `Usage`.